Hospitality software is Amara's trade, and she wants her first callable action to be a harmless one: take a guest's name and return a greeting. She needs to know how to declare the action, its input and its reply.

In v2 of the MCP (Model Context Protocol) TypeScript SDK, `server.registerTool` takes three arguments: a tool name, a config object and an async handler. The config holds `title`, `description`, an `inputSchema` built with Zod's `z.object({...})`, and `annotations` such as `{ readOnlyHint: true }`. The handler returns a `content` array with text items. Anthropic's mcp-builder skill shows this example:

```typescript
import * as z from "zod/v4";

server.registerTool(
  "example_greet",
  {
    title: "Greet",
    description: "Greet someone by name",
    inputSchema: z.object({ name: z.string().describe("Who to greet") }),
    annotations: { readOnlyHint: true }
  },
  async ({ name }) => ({ content: [{ type: "text", text: `Hello, ${name}!` }] })
);
```

Here `server` is the `McpServer` instance that Amara's `createServer()` function builds.